**Runbook entry: `stop_reason` is `model_context_window_exceeded`**

**Applies to:** Claude API conversations that use thinking, the reasoning Claude returns in thinking blocks.

**What the value means.** Generation reached the limit of the context window and stopped there. The absence of an error at send time is normal, because the API accepts a request even when input plus `max_tokens` adds up to more than the window.

**Check 1: the response itself.** Thinking produced by the current request takes up window space, counts toward `max_tokens` and is billed as output.

**Check 2: the tool loop.** When a turn spans several requests, the thinking from its previous requests is still in the window and is billed as input. It is outside `max_tokens`, so that limit says nothing about how much of it has piled up.

**Check 3: earlier turns.** Disabling thinking is not a reliable way to free space. With thinking off, blocks from previous turns can still sit in the context and be billed as input. If the amount of retained thinking shifted unexpectedly, look for a model switch or an edit to the history. Either can cause a block to be dropped, and the preserved thinking rules say when.

**Remedies.**

- Measure the conversation with token counting before sending it, and compare the result plus `max_tokens` with the window.
- Use thinking block clearing to override the model's default for earlier blocks. It can move the default either way, toward keeping fewer blocks or more, and it applies to progress updates as well.